**Q: I've never used Claude and don't have an account yet. Do I need to start on a lower plan and work up to Max, or can I get it from the start?**

You can get Max from the start, during account setup. Claude Max is a paid plan for individual consumers, and a new user subscribes this way:

1. Go to claude.ai.
2. Create a new account.
3. Select the Max plan option when it comes up during onboarding.
4. Pick a usage tier, either 5x or 20x.
5. Enter your payment information.
6. Confirm the subscription.

Neither a period on the free plan nor a Pro subscription is part of these steps.